Anthropic's Sales plugin has five skills for managing leads and books of accounts:

- `lead-triage` scores an inbound lead or ranks a lead backlog against the ICP (ideal customer profile) and recommends next actions.
- `route-lead` decides who owns an unrouted lead or opportunity and drafts the handoff notes.
- `account-tiering` scores and tiers a list of accounts or a whole book by fit and engagement.
- `account-plan` builds or refreshes a strategic account plan and syncs key fields to the CRM.
- `expansion-whitespace` finds expansion plays in an account or book, with evidence and the opportunities to create.